Two alarming messages during an M5Stack flash need not mean failure. `Lost connection, retrying` can appear intermittently mid-erase over native USB, and esptool recovers from it. A failed `watchdog-reset` teardown after the write can occur even though the flash worked; when esptool's stdout contained `Hash of data verified`, that particular failure pattern is treated as non-fatal. If needed, `flash.native_reset()` is tried next and manual-RESET coaching after that. This behavior is described by the m5-onboard skill in Anthropic's cwc-makers plugin and implemented in `flash.py` and `onboard.py`.